Anjali teaches ceramics and has three loosely related jobs on her list: get a site built for her studio, publish a workshop handout she drafted with Claude as a shareable page, and eventually move the site onto an address carrying her studio's name. She wants to know whether one add-on handles all three.

The WeInc plugin for Claude lists three included items, and each lines up with one of her jobs. The item make-website is for when a user asks for a website. The item put-page-online is for when a page, artifact or HTML already exists in the chat and the user wants it published. The item own-domain is for when the user wants the site on its own address.

Adding WeInc from the Claude marketplace, under Websites, gives her all three: make-website, own-domain and put-page-online.